Eight to 10+ hours saved every week, for 75% of engineers: that is the productivity figure Block, the company behind Square and Cash App, reported in Anthropic's case study. The savings came from engineers using codename goose, Block's open source AI agent, in an internal deployment that ran Claude as its default model on the Databricks Data Intelligence Platform.